**Q: Precision in the Claude Cookbook RAG example looks low next to recall. Is something broken?**

The system's design helps explain that gap. The pipeline in the Claude Cookbook's retrieval augmented generation (RAG) guide retrieves a minimum of 3 chunks per query. The guide notes that this may affect precision scores and that it favors recall over precision.

Precision is the share of retrieved chunks that are correct, while recall is the share of correct chunks that were retrieved. Consider a question with two correct chunks. If the system returns three chunks including both correct ones, recall is 1.0 but precision is only 2/3, because the third chunk counts against it. In the guide's recorded run, the basic pipeline averaged 0.43 precision and 0.66 recall.